**Q: My editor can't resolve `BetaManagedAgentsAutoPolicy` or the toolset class. Which namespace am I missing in the Anthropic PHP SDK?**

The classes that build a Claude Managed Agents toolset (the set of tools attached to an agent) are in `Anthropic\Beta\Agents`. Import the ones you use at the top of the file:

```php
use Anthropic\Beta\Agents\BetaManagedAgentsAgentToolset20260401Params;
use Anthropic\Beta\Agents\BetaManagedAgentsAgentToolsetDefaultConfigParams;
use Anthropic\Beta\Agents\BetaManagedAgentsAutoPolicy;
use Anthropic\Beta\Agents\BetaManagedAgentsWebFetchToolConfigParams;
use Anthropic\Beta\Agents\BetaManagedAgentsWebSearchToolConfigParams;
```

The client itself is imported separately, as `Anthropic\Client`. Since you're pulling in the `auto` policy class, plan for approvals too: a tool call can pause under that policy, and your event loop must answer it, with `deny` when nobody is watching and never with `allow` for every call.